**`APIStatusError`: present in Python, absent in TypeScript**

`APIStatusError` is a base exception class in the Anthropic Python SDK for the Claude API. A base class is a general class that more specific exceptions derive from, and a Python clause for `anthropic.APIStatusError` handles non-2xx HTTP responses that earlier clauses did not catch. Of the Python and TypeScript SDKs, only Python has it. Its companion `APIError` is a base class in both, written `anthropic.APIError` in Python and `Anthropic.APIError` in TypeScript.